**PUT or PATCH for Claude Tag bundle updates?**

*I'm writing a mock server to test code that uses the Anthropic Go SDK. I registered PATCH handlers for the bundle plugin, repository, credential and domain updates. Should those be PUT?*

Neither verb is used: register POST. Every `Update` method on the beta sub-resources under `client.Beta.Organization.ClaudeTag.Bundles`, meaning `Plugins`, `Repositories`, `Credentials` and `Domains`, sends POST to the path that the matching `Get` reads with GET.

```text
Plugins.Update       POST /v1/organizations/claude_tag/bundles/{bundle_id}/plugins
Repositories.Update  POST /v1/organizations/claude_tag/bundles/{bundle_id}/repositories
Credentials.Update   POST /v1/organizations/claude_tag/bundles/{bundle_id}/credentials/{credential_id}
Domains.Update       POST /v1/organizations/claude_tag/bundles/{bundle_id}/domains/{domain_id}
```

Your mock therefore needs a GET handler and a POST handler on each of those four routes. The fifth sub-resource, `Targets`, lists no `Update` method.